**Who's responsible for knowing which DOM element a tag like `[ref_4]` points to, me or Anthropic?**

You are. With the Claude API's browser use tool (`browser_toolset_20260801`), your executor assigns these element references when it builds `read_page` and `find` output, tagging each element:

```text
link "Getting started" [ref_2]
button "Search" [ref_4]
```

Your code also stores the mapping from each reference to its underlying node, using an accessibility-node ID, a stored selector, or an equivalent, and acts on that node when the reference returns. Claude sends it back as a target such as `{"type": "ref", "ref": "ref_4"}` on a click, `hover`, `scroll_to`, `form_input`, or `file_upload` call. It can also pass it as the `ref` parameter on `read_page` to read only that subtree.